**Claude Haiku 4.5 and other models that strip thinking**

Claude Haiku models through Haiku 4.5, Opus models before 4.5 and Sonnet models before 4.6 do not keep earlier thinking across a regular user turn. When a Claude API request with thinking enabled includes a new user message that is not a tool result, these models strip previously cached thinking blocks from context. The prompt cache is a prefix match, so every message after the first stripped block falls out of cache. Opus 4.5, Sonnet 4.6 and Haiku 5.5 preserve those blocks by default.